**Q: I added a runtime check on an API response in anthropic-sdk-rust. It would fail later anyway, but my error is clearer. Surely that passes review?**

It doesn't. REVIEW.md marks as Important a new runtime check of an API response (including a model's tool input), or a new runtime type check of input the caller's types cover, where the code could go on without it. A clearer error for a value that would fail anyway is no reason, nor is being more idiomatic or robust.

The exceptions are a null check on an optional value, a value deciding a security or permission question, a tool runner parsing a model's tool input into the tool's declared type, and reading into an error body that may not be an object, where the read would otherwise throw; its fields still pass through as-is.